Moving onto a self-hosted runner pool, or moving off one, remains possible by hand when Claude Tag refuses all other manual environment edits in claude.ai and Slack. The setting involved is `environment_id`, and the rule comes from Claude Tag read-only mode. Teams that set the environment through the Claude Tag API, a beta for Claude Enterprise organizations only, can see their value replaced by such a switch, since the later change wins.